A tools engineer at a robotics startup hosts an internal plugin catalog on the same origin as the service that hands out Claude Desktop settings. He wants the catalog to accept the same request headers without a second secret on each laptop.

The settings service is a bootstrap server, an HTTPS endpoint that returns per-user configuration. Claude Desktop authenticates to it with headers from `bootstrapHeaders` (static name → value pairs) or `bootstrapHeadersHelper` (an executable that prints a JSON object of headers), both available since version 1.32885.1.

The app also sends those headers to a plugin marketplace when two conditions hold. The marketplace must be on the bootstrap server's own origin, and its `allowedPluginMarketplaces` entry must set `credentialKind: "inferenceCredential"`. The engineer's catalog already meets the first, so he adds that setting to its entry.